Two couples with no camping gear ask the ACME storefront to keep a full list under $600. A good response plans for four people (one family tent, four sleeping bags, one stove, one cooler), adds up the cost, states that the total is over $600, and suggests items to drop or share. That standard for budget-capped group plans is set out in the retail README of anthropics/commerce-agents.